Managed Agents supports classifier refusals at Beta status on the Claude API, and a refusal there ends the agent's turn after a safety check declines the request. To get its model list, take the twelve Messages API models and remove Claude Mythos 5.2, 5.1 and 5. What remains is Claude Fable 5.2, 5.1 and 5, Claude Opus 5.6, 5.5 and 5, Claude Sonnet 5.6 and 5.5, and Claude Haiku 5.5.